A biophysicist notices that a design has a modest overall charge, yet suspects that the positive residues all crowd onto one side. She needs a way to measure that crowding. The developability checks reference in Binder Gauntlet, Anthropic's skill for designing and checking de novo miniprotein binders, defines a charge-patch calculation. It considers only exposed side chains, meaning those with relative SASA (solvent-accessible surface area) above 25%. K and R are assigned +1, H is assigned +0.1, and D and E are assigned −1. The exposed charged atoms are then clustered by distance, for example by single-linkage at 6–8 Å. The report gives the largest positive patch and the largest negative patch, each expressed as a residue count and as a solvent-exposed area in Å².